**Q: Suppose the agent has a slow report-building tool call pending, plus a quick lookup. In Claude Managed Agents with TypeScript, does the lookup have to queue behind the report?**

With the reference custom tool loop, it doesn't. That loop, the pattern meant for clients real users depend on when calls can need approval or take over 325 seconds, answers pending calls side by side. The lookup can run and send its `user.custom_tool_result` while the report is still being built.

The basic streaming loop behaves differently, since it awaits each tool inside its `for await` over the session's event stream:

```typescript
content: [{ type: "text", text: await callTool(event.name, event.input) }]
```

The next event waits until that call returns. Because the reference loop can have several calls going together, expect your `callTool` function to be invoked while an earlier invocation is unfinished. The loop needs `@anthropic-ai/sdk` 1.19.0 or later.